**Vision in the Claude API Python SDK**

Vision, Claude's ability to take images as input, runs through the same `client.messages.create` method used for text. The image is a content block with `"type": "image"` and a `source` object that supplies the picture. That block is one item in the `content` list of a user message.

```python
import anthropic

client = anthropic.Anthropic()

response = client.messages.create(
    model="claude-opus-5-6",
    max_tokens=16000,
    messages=[{
        "role": "user",
        "content": [
            {"type": "image", "source": {"type": "url", "url": "https://example.com/image.png"}},
            {"type": "text", "text": "Describe this image"}
        ]
    }]
)
```